**Five misconceptions about what a Claude task budget counts**

A task budget is an advisory token allowance for one agentic turn, which Claude tracks through a running countdown. It is a beta feature of the Claude API (header `task-budgets-2026-03-13`) on models including `claude-fable-5-2` and `claude-opus-5-5`.

**"Any user message starts the budget over."** Only a message without tool results does that. One that contains `tool_result` blocks continues the current turn, because the client is resolving tool calls from that turn.

**"Adding text next to a tool result makes it a new request for work."** The turn and its budget still continue. This message stays inside the existing turn:

```json
{
  "role": "user",
  "content": [
    { "type": "tool_result", "tool_use_id": "toolu_01", "content": "<test run output>" },
    { "type": "text", "text": "Look at the lint warnings as well." }
  ]
}
```

**"A fresh budget means earlier turns cost nothing."** Sending `{ "role": "user", "content": "Continue." }` after Claude stopped, perhaps because the budget ran out, opens a new turn with a fresh budget. Today, however, the countdown still counts earlier turns' history while it sits in the context.

**"Compaction refills the budget."** Server-side compaction in the middle of a turn resets nothing, and tokens the turn already consumed stay counted. Tokens that predate the turn are excluded even when a compaction at the turn's start summarizes them, although today this exclusion covers only the budget carried across a server-side compaction.

**"My own tally must match Claude's."** The countdown measures tokens Claude has processed in the current loop, not tokens resent between requests. A client that resends the whole history each time might reach a different number.